**Does the sandbox keep data, and can its traffic be controlled?**

A Claude Agent SDK deployment using the hybrid session pattern stops its containers while users are away, so durable storage has to exist inside the sandbox or next to it. A provider with only ephemeral disk leaves that storage to be supplied alongside, while other providers offer durable volumes. Regulated environments raise a separate question, namely whether private VPC peering, outbound proxies, and custom egress rules are supported. These checks are the persistent storage and networking criteria for choosing a sandbox provider.